The deny rules in the Claude Code Migration Kit's `settings.json` are guardrails against accidental invocation of commands inside agent loops. The kit, Anthropic's starter kit for large-scale language migrations with Claude Code, states that they are not a security boundary. Its reason is that the rules work by pattern matching on commands, and a determined wrapper script can bypass pattern matching.